**Option 1: `threading.Lock()` in the web scraper review**

`threading.Lock()` is the basis of Option 1, the traditional approach, in the Python web scraper review that Claude Sonnet 4.6 (`claude-sonnet-4-6`) writes in the Claude Cookbook memory tool tutorial (May 22, 2025). The lock is created in `__init__`, and a `with self.lock:` block then protects the appends to the shared lists. Claude offers it as one fix but recommends collecting results in the main thread instead.

```python
import threading

# in __init__
self.lock = threading.Lock()

# in scrape_urls()
with self.lock:
    if "error" in result:
        self.failed_urls.append(result["url"])
    else:
        self.results.append(result)
```